**Design note: sharing Claude Science work inside a Team or Enterprise organization**

*Goal.* Analysts in a research group run Claude Science in Claude, and their colleagues need to inspect the results.

*Prerequisites.* Two organization-level conditions matter. First, **Artifacts** has to be on, because on Team and Enterprise plans the interactive viewers, comments, and LaTeX editor all need it; an Owner checks it at **Organization settings > Artifacts**. Second, the organization has to make the **Claude Science** plugin available to the colleagues. With the plugin available, they can explore figures, tables, protein structures, and other results from a shared chat in interactive viewers without adding it.

*Default route: the shared chat.* Sharing gives teammates a view-only copy of the conversation so far. The copy does not pick up later messages automatically, so an analyst who keeps working clicks **Share** in the chat and then **Update** before asking colleagues to look again. A teammate who chooses to continue the shared chat keeps a copy of its messages and files.

*Handoff route: the export.* When an analysis changes hands, the analyst asks Claude to export it. The colleague gets a summary, the notebook, the package list, and the results. The export leaves out the input data files, so the handoff plan should say how the colleague obtains those.